An open-source contributor has three ideas for how Model Context Protocol (MCP) traffic gets checked and rewritten: a small addition to the specification, a change that breaks existing behavior, and a new area that the group does not cover yet. She wants to know who must say yes to each.

In the MCP Interceptors Working Group (WG), which defines validators and mutators for agent context, authority depends on the type of decision. Technical design within scope is decided by WG consensus. An additive spec change, like her first idea, needs WG consensus followed by Core Maintainer approval. A breaking or fundamental spec change, like her second, needs WG consensus, Core Maintainer approval, and wider review. Scope expansion, her third idea, requires Core Maintainer approval. How proposals are prioritized within the group is decided autonomously by the WG Leads.